The operator of a travel-booking assistant wants each self-hosted Claude Managed Agents server to keep answering for a short while during a rollout, after it has been told to stop, while also announcing that it is on its way out.

`server.shutdown_delay` provides that window. After a stop signal, the server goes on serving for the configured time, and throughout that time its readiness probe answers `not_ready`. The default is `0s`, so there is no such period until one is set, and the largest accepted value is `5m`. A duration is written as a number with a unit:

```yaml
server:
  shutdown_delay: 30s
```

This goes in the server's YAML settings file and takes effect after a restart. The corresponding environment variable is `CMA_SERVER__SHUTDOWN_DELAY`.